**Doesn't a low usage count in Claude Enterprise analytics mean that the team rejected Claude? And a high one means we're done?**

Neither conclusion follows from the number alone. Claude Enterprise adoption numbers are diagnostics rather than proofs: a low figure tells you where to look, and it can't tell you what you'll find there. One shape on the dashboard usually has more than one possible cause. A low count can come from a team that was never properly enabled, meaning its members weren't told about Claude or trained to use it. A high count can be the work of one enthusiastic team while other groups barely participate. Trace the number to each cause that could produce it before you decide what it means.